The payroll-prep skill in Anthropic's small-business plugin gives Claude a direct instruction for job costing: "Do not invent a burden rate." A burden rate is a loading applied on top of raw wages when labor cost is allocated to jobs. The skill's example is a made-up 22% loading, which it says makes every job margin wrong in the same invisible direction. Claude applies a burden rate only when the owner has given one.